**Q: My understanding is that Claude Tag only investigates an alert after someone tags it. And if I schedule checks instead, won't it spam the channel every time it runs?**

Neither has to be true. A Claude Tag routine, which is standing work you set up with a Slack message, can start diagnosis before anyone asks. The routine combines two things: a scheduled check of the dashboard against its last known state, and an investigation kicked off for any change. It posts only when something changed, not on every check, so an unchanged dashboard produces no post. Set it up in the channel that receives your alerts, which needs a Monitoring connection such as Datadog, Sentry or PagerDuty.